**Choosing the model behind WebSearch in Claude Code**

In a local Claude Code session, you can decide which model performs WebSearch searches and writes the summary of what they return. To have the model that asked for the search do this work, give the value `inherit` to the environment variable `CLAUDE_CODE_WEB_SEARCH_MODEL`:

```bash
export CLAUDE_CODE_WEB_SEARCH_MODEL="inherit"
```

A full model ID or an alias like `sonnet` works as well. The choice cannot get around the `availableModels` setting, since a model blocked there is ignored. Claude Code supports the variable from v2.1.349 onward.